**New file or existing file: different routes through one Skill**

Building a DOCX file from scratch and altering an existing one call for different techniques, and an Agent Skill can reflect that in its headings. For a new document, Claude is told to use docx-js and is pointed to `DOCX-JS.md`. For a simple change to an existing document, the inline instruction is to modify the XML directly; tracked changes and OOXML details are left to `REDLINING.md` and `OOXML.md`. Those two routes are the "Creating documents" and "Editing documents" sections of `SKILL.md` in Anthropic's DOCX Processing example Skill.